**Worked example: a failed-payment message with the Design plugin's ux-copy skill**

Suppose a designer needs the text for a declined payment and turns to ux-copy, the interface-writing skill in Anthropic's Design plugin. A request that says only "error message" is weak, and the skill's tips recommend being specific about context. The designer writes:

```
/ux-copy Error message when payment fails
```

Following the other two tips, the designer adds a description of the brand voice, "We're professional but warm", which helps Claude match the tone, and notes how the user is likely to feel. The skill's reasoning on that point is that error messages need empathy, whereas success messages can celebrate.

For errors, the skill prescribes three parts in order: what happened, why, and how to fix it. Its own example divides this way:

- What happened: "Payment declined."
- Why: "Your card was declined by your bank."
- How to fix: "Try a different card or contact your bank."

The tone called for is the error tone, empathetic and helpful. Had the request concerned a success message, the target would be celebratory but not over the top. A warning would aim to be clear and actionable, and a neutral message informative and concise.

The skill's output template arranges the reply in four sections. Recommended Copy gives the proposed text for the element. Alternatives is a table of options A, B and C, with columns for copy, tone and "Best For". Rationale explains why the copy works in terms of user context, clarity and action-orientation. Localization Notes closes the reply with what translators should know, such as idioms to avoid, character expansion and cultural context.